**Our chat history occasionally has Claude Managed Agents replies with the ending chopped off. We build each stored reply from the `event_delta` fragments. Is that the cause?**

Quite possibly. Event deltas, the beta live preview in Claude Managed Agents, are a best-effort display aid, and deltas can be shed under load. The guarantee is narrower than your code assumes: if you join a preview's fragments in arrival order, grouped by `(event_id, index)`, you get a prefix of `content[index].text` in the buffered `agent.message`. That prefix may be the entire text, or it may stop short. Write your history from the buffered `agent.message`, which is always the authoritative record, and use the accumulated fragments only for on-screen rendering until it shows up.